Every midnight, a scheduling bot's prompt cache on the Claude API stops matching, because today's date is written into its system prompt. A change that close to the start of the prefix invalidates all content behind it. The active mode and the user's name cause the same trouble in that position. The fix is to move these values into `messages`, either as a `{"role": "system", ...}` entry on models and platforms that support one or as text in a user message otherwise. The top-level `system` text then stays frozen.